Before letting his team link an AI assistant to their phone agents, an IT lead at a property management firm asks two things. Can the assistant only look, or can it also alter things? And could someone wipe out a working agent with a careless sentence?

The listing for the Synthflow connector in the Claude marketplace answers both. Synthflow is a service for building and operating AI voice agents, and its connector does more than view: it reads the user's workspace data and can make changes on the user's behalf. Its tools include deletions such as `delete_agent` and `delete_knowledge_base`. On the second question, the listing says that "destructive actions like deletions are clearly marked and confirmed." The IT lead should therefore treat the connector as having write access, with a confirmation step that the listing promises for destructive actions.